**Honestly, does it matter if one Agent Skill is `process-pdfs` and the next is `spreadsheet-analysis`? Each name is valid by itself.**

Each is an acceptable name, but Anthropic lists inconsistent patterns within a skill collection among the things to avoid. A single convention pays off in four ways. People can refer to Skills more easily in documentation and in conversation. A reader can tell what a Skill does from the name alone. Sorting and searching through many Skills gets simpler. And the library stays professional and cohesive. For your pair, choose one style: `process-pdfs` with `analyze-spreadsheets`, `pdf-processing` with `spreadsheet-analysis`, or the suggested gerund form, `processing-pdfs` with `analyzing-spreadsheets`.